A marketing writer named Dana has months of campaign work in Claude. When she hears that her company's Standard and Premium seats are being replaced, she starts copying old chats into documents, afraid she will land in an empty new account.

The copying isn't needed for this change. The Claude Enterprise seat migration creates no new org and keeps the same account. These items stay the same:

- Organization ID and UUID
- All user accounts and sessions
- SSO and domain verification
- Conversations, projects and memories
- Compliance API access and keys
- Admin roles and permissions
- Feature and capability toggles

Dana's campaign projects and chat history remain in place once her seat becomes a Claude Enterprise seat. Her company's admins likewise keep their roles, single sign-on setup and feature toggles.